Computer use in Claude Cowork and Claude Code, which lets Claude click, type and navigate apps through the Claude Desktop app, is being shared early by Anthropic because it is the kind of capability that improves with real usage. If it doesn't work as expected, you can report the problem with the in-app feedback button. The feature is in beta and available on Pro, Max, and Ultra plans.